**`session.status_idle` as the driver of a Python auto-approval loop**

`session.status_idle` can drive automatic approval in Claude Managed Agents (beta). On `requires_action`, this Python SDK loop allows each call listed in `stop_reason.event_ids`, and on `end_turn` it exits. Use it only when the session has no custom tools and doesn't run in a self-hosted sandbox.

```python
with client.beta.sessions.events.stream(session.id) as stream:
    for event in stream:
        if event.type == "session.status_idle" and (stop_reason := event.stop_reason):
            match stop_reason.type:
                case "requires_action":
                    for event_id in stop_reason.event_ids:
                        client.beta.sessions.events.send(
                            session.id,
                            events=[
                                {
                                    "type": "user.tool_confirmation",
                                    "tool_use_id": event_id,
                                    "result": "allow",
                                },
                            ],
                        )
                case "end_turn":
                    break
```